**Decision guide: which compaction approach fits your Claude application?**

Compaction means compressing a long conversation into a summary so that work can continue within the context limit. Three questions lead to the right approach in the Claude Cookbook.

**Do your conversations run long enough to need it?** Long-running conversations with Claude can go past context limits, and important information is lost when that happens. If you are building a customer service agent, a creative writing tool or a coding assistant, session memory management is critical to continuity and quality.

**Is the application conversational or agentic?**

| Your situation | Recipe to follow |
|---|---|
| A conversational application where you want manual control over compaction | Session memory compaction (published January 16, 2026) |
| An agentic workflow where you want automatic, SDK-based compaction | Automatic Context Compaction |

The two are separate recipes. A team that wants the SDK to compact an agent's context automatically gets the better fit from Automatic Context Compaction.

**With manual control, traditional or instant?** The session memory compaction recipe presents traditional compaction and instant compaction as two strategies, to be chosen according to the use case. Instant compaction builds the session memory, meaning the structured summary of the conversation, with background threading. Its benefit is that user wait time at compaction is eliminated, so it suits an application in which making the user wait would be a problem.

The use of threads should not put you off the instant strategy: familiarity with Python threading is helpful for the recipe but not required. What it does require is Python 3.11 or higher, the Anthropic SDK, an Anthropic API key, and a basic grasp of Claude API usage and message formatting.